**Q: My role keeps changing and so does my writing. Can Claude Cowork update my /my-voice skill automatically without wiping the rules I added myself?**

Yes, with a scheduled task. Ask Claude to schedule the refresh, or open Scheduled in the sidebar. The task re-reads your last 90 days of sent mail and Slack and merges anything new into `/my-voice`, your saved writing profile, while preserving hand-added rules. A monthly refresh is the suggested rhythm; this example prompt sets a weekly one:

```
Set up a scheduled task for every Sunday at 6pm: re-read my sent mail and Slack from the last 90 days, update the /my-voice profile with anything new, and keep every rule I've added manually intact.
```